`--nested-model-access [bool]` lets commands inside a session on the Claude Code self-hosted runner run `claude -p` and call the model as the session's owner. It is off by default, requires v2.1.327 or later and `--nested-model-allow`, and pairs with `SELF_HOSTED_RUNNER_NESTED_MODEL_ACCESS`. The calls can bill usage credits without asking, and they stay out of the session's record. To keep people's access apart, run their sessions as separate Unix users. Self-hosted environments are in public beta on Team and Enterprise plans.

```bash
claude self-hosted-runner --environment-secret-file /etc/runner/secret \
  --nested-model-access --nested-model-allow <model-id>
```